# Decision Guide: Is Your Deployment Ready for Claude Opus 5.6?

Claude Opus 5.6 (`claude-opus-5-6`) is designed for knowledge work and long-running agentic coding. Thinking, effort and tool choice settings written for Claude Opus 5.5 are accepted unchanged. Readiness also depends on your platform and account setup.

**What is your data retention arrangement?** Claude Opus 5.5 sets no retention requirement. Claude Opus 5.6 requires 30 days of retention, with an exception for organizations eligible to use it under zero data retention (ZDR).

- On the Claude API, a request that misses the requirement gets a 400 error.
- On Claude Models on Google Cloud (Google managed), it gets a 403 error until data sharing is turned on.
- With Legacy ZDR or any cloud platform, check before switching whether retention must be turned on.

**Do you run computer use on Amazon Bedrock?** If your agent declares `computer_20251124`, hold the switch. Bedrock accepts that tool for Claude Opus 5.5, but Claude Opus 5.6 returns a 400 error. Migrate to the `computer_toolset_20260801` toolset and update the agent loop first.

**Do you use structured outputs or strict tool use?** Plan for the rare response that doesn't match your schema. Claude Opus 5.6 can end such a response with the stop reason `schema_enforcement_failed`, a value unknown on Claude Opus 5.5, whereas Amazon Bedrock returns an error. Inspect the stop reason and handle the failure before you parse JSON or run a strict tool call.

**Do you have more than one account?** Thinking blocks, the reasoning that you send back in later turns, are account-independent on Claude Opus 5.5. On Claude Opus 5.6 they function only in the producing account or a linked one, and the API discards them elsewhere. Keep each conversation in its original account (its organization, on the Claude API).